Acting on a webpage does not have to depend on pixel coordinates alone. On Claude Platform, Claude can also target element references, because it has page-aware calls available next to ordinary clicking and typing. Those calls include `read_page`, `find`, `form_input` and `get_page_text`, and they are member tools of the browser use tool.